**My MCP App's embedded website loaded fine the whole time I was testing by URL. Now our connector has a Community listing at that same server URL and the iframe doesn't show the site. What changed?**

The way Claude classifies your connector changed. For embedded sites, a connector is custom only when a user added it by URL and its address matches no directory listing. Once the server URL matches a Connectors Directory listing, Claude treats the connector as that directory connector, even if it was added by URL.

Under a Community listing, Claude blocks embedded-site origins, so a site that loaded during testing is now blocked. The view still opens and Claude shows no message, which is why your view should include a fallback. Among directory connectors, sites load only when a Verified listing allows the origin.